**Q: Which filter names work on `subTransaction` in TRES Finance's GraphQL API? I need wallet, amount range, counterparty and dates.**

The tres-rollup-review skill, in the TRES Finance plugin for Claude Code, lists these `subTransaction` filter names as verified:

| Intent | Filter |
|---|---|
| Wallet | `belongsTo_In: [ID]` |
| Asset by key | `asset_In: [ID]` |
| Direction | `balanceFactor: Float` (-1 / 1) |
| Min / max amount | `amount_Gte` / `amount_Lte` |
| Sender / recipient | `sender_Identifier_In: [String]` / `recipient_Identifier_In: [String]` |
| Method id | `tx_MethodId: String` (single) / `tx_Classification_MethodId_In: [String]` |
| Sub-transaction type | `type: String` / `type_In: [String]` |
| Exclude already-rolled-up | `excludeRollups: true` |
| Exclude gas/fee | `excludeGasFees: true` |
| Dates | `timestamp_Gte` / `timestamp_Lte` (DateTime) |

For your case, combine `belongsTo_In`, the amount pair, the sender or recipient filter and the timestamp pair.